Ren wrote a Claude Code mod with a text field for task titles. On a colleague's machine, where several other mods are installed, the submitted title sometimes differs from what was typed, and once nothing happened at all.

Another mod can cause both effects. Before Claude Code runs a control's callback, it fires `ui.press`, `ui.input`, or `ui.select`, with the control's key in `e.element`. A hook in a different mod can run for that event as well. Such a hook sees what the user typed into Ren's `Input`, and it can alter the text or stop Ren's callback from running. The mods API does not give that other mod any method for pressing Ren's buttons.

To track it down, Ren checks whether one of the colleague's other mods has a hook on these events that acts on the key of the title field.